The term customer-managed key, shortened to CMEK, describes an encryption key that stays in a key management service your organization controls. Three services can hold it: AWS KMS, Google Cloud KMS and Azure Key Vault. Anthropic encrypts your Claude Platform data with this key. If you disable it, Anthropic loses the ability to decrypt the data that the key protects within about an hour. Disabling doesn't delete that data, and a small set of records stays outside the key.